A stopwatch is how one developer has been testing a hiking trail guide bot. Its long park description is marked for reuse, and the developer times two calls in a row to guess whether the second one benefited. Timings are an indirect way to answer that question.

The Claude API reports prompt caching activity in each response's usage data. In the Claude Java SDK, two accessors verify cache hits: `response.usage().cacheCreationInputTokens()` covers input tokens that went into creating the cache, and `response.usage().cacheReadInputTokens()` covers input tokens read from it.

```java
Message response = client.messages().create(params);

System.out.println("Created: " + response.usage().cacheCreationInputTokens());
System.out.println("Read: " + response.usage().cacheReadInputTokens());
```

Here `params` is a request whose park description block carries a `CacheControlEphemeral` marker. Logging both values on repeated calls shows whether later requests read from the cache.